**What questions does an NCR have to answer, and does the order matter?**

According to the ncr-writeup skill in Anthropic's Claude for Manufacturing plugin, a nonconformance report (NCR) has to answer four questions, and the order matters because each one depends on the last.

1. What was found: the observed condition, measured where possible.
2. Against which requirement: cited to a document and a locator within it.
3. How many parts: rarely just the one somebody found.
4. Where they physically are: the skill calls this containment.

The skill is built around these four questions in that sequence, so it establishes the condition and the violated requirement before it scopes the quantity and locates the parts.